A reporting specialist already has a commentary document with the company's headings in it, and she wants Claude Cowork to fill in that document rather than start a second one. Her colleague wants the opposite: a separate draft he can check first. The wording of the prompt decides which they get.

When a Cowork prompt names a specific file as the output, Cowork edits that file. When no file is named, Cowork creates the draft in the working folder, the folder it has been pointed at, for the user to audit. So she includes her document's filename in the request. He leaves filenames out, writing something like "Write it to the close folder," and reviews the new draft that appears there.